**How much leeway should a protocol give for when a participant actually shows up for a visit?**

That leeway is called the allowable window. The NIH/FDA clinical trial protocol template in Anthropic's `clinical-trial-protocol` skill says windows should be stated for all visits in the Schedule of Activities (Section 1.3). It sets no single width. Instead, you consider feasibility and how relevant the visit's time point is to the study endpoints. Pharmacokinetic (PK) studies may allow little or no variation, with required time points measured in minutes or hours. A 6-month follow-up visit, by contrast, might have a window of several weeks. The template's own example schedule uses windows such as "Day 7 ±1" for Visit 2.